**Why begin at `medium`?**

The value `medium` is what Claude Opus 5.6 uses for thinking depth when a request specifies nothing else, and Anthropic suggests it as the first level to try. The setting that holds this value is effort, the main lever over how much the model thinks. A Claude API request sets it through `output_config.effort`. Go and C# code refers to the same setting as `OutputConfig.Effort`, while PHP and Java code uses `outputConfig.effort`.